**Telling Claude Code where a mod's code lives**

Claude Code learns a mod's entry point from the `modules` list in `hooks/hooks.json`. With the JavaScript saved as `hooks/register.js`, that file reads:

```json
{ "modules": ["./register.js"] }
```

Details that describe the plugin, such as `name`, `version`, `description`, and `author`, go in the manifest at `.claude-plugin/plugin.json`. Put the `.claude-plugin` and `hooks` directories inside one directory, and these three files together (manifest, `hooks.json`, and code) form the kind of plugin that Claude Code calls a mod.